**Adding memory stores to an existing container-per-session setup**

A self-hosted Claude Managed Agents deployment that already launches one container per session needs a change on only one side of the split when its sessions begin attaching memory stores. The host can go on claiming work with `ant beta:worker poll --on-work` or the SDK poller. Inside the container, `ant beta:worker run` has to go, since the CLI worker has no store mounting. Its replacement is an entrypoint written with the Python, TypeScript or Go SDK that builds an `EnvironmentWorker` and calls `handle_item()` (`handleItem()`, `HandleItem()`).